**Does the API sleep for me when Claude calls `wait`?**

*I expected something like long polling, with the request staying open until my job finishes. How does Anthropic's example Python async tool loop handle it?*

The Claude Messages API keeps no connection open during a wait and measures no timeout, so the waiting happens in your application.

When a response calls only `wait` while a call is running, the example loop holds the wait call, meaning that it leaves the call unanswered. The hold lasts until a running call finishes or the time limit passes. The loop then answers the wait call and sends the late results in the same message.

When a response calls only `wait` and no call is running, the loop answers right away. It also skips the hold when `wait` comes with another tool call.